**Does each fresh `page` token on the Compliance API local session messages endpoint give me another 24 hours?**

No, the clock doesn't restart with each page. It is tied to the walk, which is one pass through the pages. The `page` tokens in a walk on the local session messages endpoint expire 24 hours after that walk's first page. A token you received 23 hours into the walk therefore has about an hour left. Finish the walk, or resume it after a pause, inside that window. Once the window has passed, start over by sending the request without the `page` parameter.